Part 4 of the regulatory-legal plugin's cold-start-interview skill, from Anthropic's claude-for-legal repository, sets up feed sources in 2-3 minutes. Free feeds are the baseline, so every team gets monitoring regardless of its subscriptions. Claude also asks about a paid regulatory feed subscription (which provider, which alerts) and about CourtListener (which trackers), both labelled "additive, not required." If the user has them, they are configured as an enrichment layer on top of free feeds; if not, free feeds are sufficient to proceed.